**Q: Checklist wanted: which options do I tick in the Claude Console when making a workspace for a customer-held bucket, and is anything irreversible?**

As an Organization Admin on Claude Platform, follow **Create workspace** on the Workspaces page and select:

- **Use this workspace exclusively for one of your customers**
- **Enterprise Frontier Safeguards**
- The customer's bucket, for both storage settings
- The customer's encryption key, if there is one

Several choices can't be undone. You can't change or remove the workspace's customer later, and attaching a key is permanent. Access Transparency also turns on permanently for a workspace with Enterprise Frontier Safeguards, and the bucket is tied to your organization from its first successful attach.